A solar installer's app estimates panel output through a shading model that takes minutes. The developer planned to create plain sessions and switch on background tool calls later for larger roofs, adding a spending cap once usage grew.

Claude Managed Agents (beta, header `managed-agents-2026-04-01`) doesn't allow either change after the fact. Async tools, which let the agent keep working and replying while its tool calls run, are set when the session is created and stay fixed. In the Python SDK:

```python
session = client.beta.sessions.create(
    agent=agent.id,
    environment_id=environment.id,
    async_tools={"type": "enabled"},
)
```

The setting can add runtime and token costs. A session budget limits them, but it must go in this same create request because it can't be added later. The call above sets no budget. A budget's amount is in cents, so "500" means $5.